A .NET developer who wants to reach the Claude API has two similar names to keep apart: the one typed in the terminal and the one typed in code. Inside the quickstart's `ClaudeQuickstart` console project, which is started later with `dotnet run`, the terminal name installs the Anthropic C# SDK. The code name creates the object that sends requests. The package is `Anthropic`, while the class is `AnthropicClient`.

```bash
dotnet add package Anthropic
```

```csharp
var client = new AnthropicClient();
```